Obtaining and keeping a working user token for Zoom chat takes five steps. An app first sends the user to Zoom's authorize URL, then gets a `code` back at its redirect URL. That `code` is traded for two tokens, an `access_token` and a `refresh_token`, which are saved separately for each user. Once the access token expires, the app refreshes it. The sequence is the flow summary given for the Zoom Team Chat API in the Zoom plugin's OAuth setup example in anthropics/knowledge-work-plugins.